# How to get a file read after an `@` mention fails in Claude Code

An `@` mention names a file in your prompt so that Claude Code reads it. Sometimes the result is a short notice that begins with `not read:`. The words after the colon tell you what to do. Two of the three notices here involve a symlink (symbolic link), a path that points to another file.

1. **Read the reason.** Match it to one of the three steps below.
2. **For `not read: too large`,** ask Claude to read the file by its path. For example, write "Read the file at logs/build.log" in place of the mention.
3. **For `not read: symlink is broken or leaves the project`,** find out which half applies. A broken symlink needs to be repaired. If the link works and simply points outside the project, ask Claude to read the file that it points to.
4. **For `not read: symlink to a likely secret`,** decide first whether Claude should see the target file at all, because it hasn't been read. If you do want that, add a `Read` allow rule for that file, which is a permission rule that allows reading it. The rule is for the file that the symlink points to. Then mention the symlink again.

These notices and fixes are the same in the Claude Code CLI, the Desktop app and cloud sessions.